**Claude Desktop won't save a sign-in although KDE Wallet works**

On the KDE Plasma desktop, the Claude desktop app (beta on Linux) can display "Your sign-in won't be saved on this device" while KDE Wallet, the keyring that ships with Plasma, is working. The cause is a second keyring: with GNOME Keyring installed alongside KDE Wallet, the pair conflict. GNOME Keyring is the one to take away, by running `sudo apt remove gnome-keyring` and then restarting the computer.